**Choosing between "from now" and replay for MCP webhooks**

When registering a webhook under the Model Context Protocol Events extension (SEP-3415, Final, created 2026-10-05), a client can ask only for new events or for replay from an earlier position. Sending `null` starts at the present, and sending a stored position asks for replay, which the server honors if a durable upstream backs the event type. Keeping that position is the client's job, since a restarted server has not saved one for each subscription. The setting is the `cursor` param of `events/subscribe`.